**What `/scroll-speed` saves**

The `/scroll-speed` command, which tunes wheel scrolling in Claude Code's fullscreen rendering (a research preview), writes the same value that the `CLAUDE_CODE_SCROLL_SPEED` environment variable sets and persists it to `~/.claude/settings.json`. The two have different ceilings: the variable accepts up to 20, while the dialog stops at 10. Suppose you set this:

```bash
export CLAUDE_CODE_SCROLL_SPEED=15
```

The dialog then displays 10, and saving from it persists 10.